# Project proposal: refreshing a museum directory with batched web search

**Goal.** Update opening hours for 5,000 museums each quarter, using Claude's web search tool to find current pages. The requests go through the Message Batches API on the Claude API.

**Feasibility.** Batch requests can include the web search tool.

**Search fees.** A search made in a batch costs what it costs in a regular Messages API request, which is $10 USD per 1,000 searches. Assuming two successful searches per museum, the job runs 10,000 searches for $100. Batching does not lower that line of the budget.

**Token costs.** The content that searches produce is billed at standard token costs, separately from the $100. Search results are input tokens, and that includes the time while Claude continues searching within a turn, so the first search's results count as input during the second. Results also count as input in later conversation turns. This design asks one question per museum with no follow-up, which avoids that later charge.

**Schedule risk.** The Batches API throttles web search requests per organization in order to protect shared capacity. A batch of this size, with this many searches, might therefore take longer to complete. The publication date should leave slack after submission.

**Actions before the first run.**

1. Open the Rate limits page in the Claude Console at https://platform.claude.com/spending/rate-limits and record the organization's web search rate limit.
2. Compare that limit with the planned 10,000 searches.
3. If the limit looks too low for the schedule, contact sales from the same page to request a higher one.